A developer building a recipe-scaling app in PHP wants the Claude client to try failed calls a few more times. Out of habit from other libraries, she writes `new Client(maxRetries: 4)`, which does not match the constructor.

In the Claude API PHP SDK, the `Anthropic\Client` constructor accepts neither a `maxRetries:` nor a `timeout:` argument. Both belong inside the `requestOptions:` array:

```php
use Anthropic\Client;

$client = new Client(requestOptions: [
    'maxRetries' => 4,
]);
```

When `maxRetries` is left out, the value is 2. The `requestOptions:` argument is also accepted per request, on `create()` and the other methods, so a single call can carry its own retry count. One caution applies to the `'timeout'` option: the SDK doesn't enforce it, and a working timeout has to be configured on the HTTP client.